A plain Java `true`, `42`, `"Hello World!"` or `null` sometimes has to be turned into a JSON value for a Claude API request, for example when setting an undocumented property. The Anthropic Java SDK covers booleans, numbers, strings and null with a single factory method, which is also the simplest route to such a value:

```java
JsonValue text = JsonValue.from("Hello World!");
JsonValue count = JsonValue.from(42);
JsonValue flag = JsonValue.from(true);
JsonValue nothing = JsonValue.from(null);
```

That method is `JsonValue.from(...)`, on the class `com.anthropic.core.JsonValue`.